The Renewal Watcher managed-agent template in anthropics/claude-for-legal is the cookbook for `POST /v1/agents`. It shares its source with the `renewal-watcher` Claude Code agent and the `renewal-tracker` skill, and it is paired with the commercial-legal plugin. Its README calls it a "cookbook, not a product." Ironclad is assumed as the CLM (contract lifecycle management system) of record, because the paired plugin assumes it. Teams on Agiloft, Ironclad alternatives, iManage or a Google Drive of signed PDFs should swap the MCP endpoint accordingly.